**Porting note: a Claude Opus 5.6 coding agent moves from Java to Go**

The agent runs on the Claude API and edits code across long turns. Moving it between SDKs changes two names and leaves the behavior-related choices alone.

**Names that change**

| Setting | API field | Java (same in PHP) | Go (same in C#) |
| --- | --- | --- | --- |
| Effort, the main control for how much the model thinks | `output_config.effort` | `outputConfig.effort` | `OutputConfig.Effort` |
| Token limit | `max_tokens` | `maxTokens` | `MaxTokens` |

**The limit to carry over.** Set `MaxTokens` to 128,000 and keep streaming the response, as recommended for agentic coding on Claude Opus 5.6. Sizing the limit by visible output alone is a mistake: thinking is charged against it even when it isn't returned, and a smaller value can end a long turn early.

**The prompt text to carry over.** Claude Opus 5.6 can begin calling tools in agentic coding before the user has heard its plan. The Java version saw this and added the following to its system prompt:

```text
Before you start, tell the user in a sentence or two what you plan to do. While you work, give the user a short update alongside your next tool call whenever you start a major new part of the work, change your plan, or launch something slow.
```

Anthropic's testing found that the plan then reliably came first, at about 10 percent more output tokens.

**The rendering logic to rebuild.** The plan and most short updates come as `text` blocks, while longer updates come as progress-update `thinking` blocks. The Go client should send `thinking: {"type": "adaptive", "display": "updates"}` with the `thinking-display-updates-2026-08-18` beta, then display the `text` blocks and any `thinking` block that has text.